A database administrator keeps sending back schema changes that delete data without first copying it elsewhere. Her rule is yes-or-no, and she assumes something so mechanical doesn't belong in written instructions for an AI agent.

According to Delba de Oliveira's July 22, 2026 article on verification loops in Claude Code, it does belong. A check captured as a verification loop, a cycle in which Claude checks and attempts to fix its work, doesn't have to be qualitative. The article's own example is close to her case: "Reject any migration that drops a column without a backfill step". It describes this as a deterministic rule that no generic linter will catch but a project-specific one will.

The article's test is repetition: anything you keep having to enforce by hand as a manual check qualifies. She has enforced hers by hand many times, so she can write it down and capture it.